Six calls check the browser toolset without a model or API key. Four should succeed: `navigate`, `read_page`, `left_click` on a `ref_N` from the read, and `get_page_text`, which reveals the click's effect. Two should return `is_error`: navigating to that page via `127.0.0.1`, and a `wait` over 30 seconds. They target a small localhost page, the only one the policy allows, and go through the entry point the tool runner uses. Each `tool_result` is printed as the model would see it, and a mismatch causes a non-zero exit. This is `python exercise.py` or `npm run exercise` in the Browser Toolset Quickstart (anthropics/claude-quickstarts).